A client that receives HTTP status 403 from Get Spend Limit, the Claude API's beta organization endpoint for retrieving a spend limit by ID, can check whether the failure is `spend_limits_admin_api_writes_not_enabled` by reading the response body. Codes specific to this endpoint are nested under `error`, then under `details`. The full path of the field to read is `error.details.error_code`.